Who decides which skills (packaged task instructions) and plugins (bundles of skills, hooks and MCP configs) engineers can use is one early concern when a large organization adopts Claude Code. A second is stopping thousands of engineers from separately rebuilding the same thing, and a third is ensuring that code generated by AI gets the same review as code written by people. Anthropic's large-codebase article of May 14, 2026 lists these as examples of governance questions, which it says arise early, particularly in regulated industries.